**I added an extra key to my Claude Code plugin manifest and the validator says it's unknown. Will the plugin break when it loads?**

It won't break because of that key. Claude Code ignores unknown manifest fields at load time, which also means the field has no effect.

`claude plugin validate` prints `Unknown field '<key>'` whenever the manifest contains a field the schema doesn't define. This is a warning, and it fails validation only if you pass `--strict`.

To clear it, delete the field, or rename it to the name the message suggests. The suggestion is worth reading, because a misspelled field name is ignored just like any other unknown field.